# How to measure Enterprise Managed Auth use for Claude connectors

Enterprise Managed Auth is an organization-managed credential provisioned through the organization's identity provider. To see how many members use it for each connector, query Get Connector Usage, a beta Claude API analytics endpoint. You need a Claude Enterprise plan and an API key with the `read:analytics` scope.

**1. Choose a window that begins on or after 2026-07-01.** Sending `starting_date` switches on rollup mode, which aggregates over the range. The two auth fields are computed exactly over the window, as distinct users with at least one qualifying day, only if the whole window starts on that date or later. An earlier start makes every managed-auth field null. The API never reports a value for just the covered part.

```bash
curl "https://api.anthropic.com/v1/organizations/analytics/connectors?starting_date=2026-08-01&ending_date=2026-09-01" \
    -H 'anthropic-version: 2026-10-21' \
    -H "Authorization: Bearer $ANTHROPIC_API_KEY"
```

`ending_date` is exclusive, so this request covers all of August 2026.

**2. Read the two fields on each row.**

- `managed_auth_distinct_user_count`: distinct users whose connector use ran on Enterprise Managed Auth, read from the token record that each request used.
- `individual_auth_distinct_user_count`: distinct users whose use ran on their own individual credential, connected through their own consent flow.

**3. Report them side by side, without adding them.** The counts are independent and do not partition the user base. Someone whose requests used both kinds of credential is counted in each field, and someone whose requests used no stored credential is counted in neither. A pie chart of "managed versus individual" therefore misrepresents the data, while two separate bars per connector show it correctly.